Owners of the same dishwasher ask an appliance maker's support chat how to clean the filter, and Claude's answers differ in both layout and content. The developer wants a list of things to try.

Four prompting techniques make Claude's outputs more consistent:

- **Specify the exact format.** Define it with JSON, XML or a custom template.
- **Constrain with examples.** A sample of the wanted answer is more effective than abstract instructions.
- **Ground answers in retrieval.** Base the reply on retrieved material, here the passage about the filter from the product manual.
- **Prefill the response.** Write the start of the `Assistant` turn in the wanted format. This is not supported on Claude 4.6 and later models or Claude Mythos Preview.

Should the chat widget need JSON that follows a schema, structured outputs is the recommended feature instead, unless the answers need more flexibility than a schema allows.